**Q: Before I tell Claude Opus 5.6 to stop omitting points from research reports, I'd like to budget for it. If replies get a third longer, does the bill rise by a third too?**

Cost rose less than length in Anthropic's testing. The system prompt text measured on Claude Opus 5.6 was this:

```text
Do not set yourself a word, page or item target. Keep each point tight, but never shorten the work by leaving points out: the reader uses it as the full record and will not re-read the sources, so anything omitted is lost to them. Keep any summary short and let the body run as long as the material needs.
```

Responses to legal and research tasks came out 25–35 percent longer and 15–25 percent more expensive. The benefit observed was more complete legal work. Given that added cost, include the text only where you need the extra detail, not by default.